**A code reviewer told me to swap two lines in my Claude Managed Agents script so that `stream` comes before `send`. Both calls get awaited anyway, so does the order matter?**

It matters, and your reviewer is right. A Managed Agents stream delivers only the events that occur after it opens. If you post the `user.message` first, whatever the session emits before the stream is live never reaches that stream. The pattern is called stream-first, and with the beta session methods of the Anthropic TypeScript SDK it looks like this:

```typescript
const stream = await client.beta.sessions.events.stream(session.id);
await client.beta.sessions.events.send(session.id, {
  events: [{ type: "user.message", content: [{ type: "text", text: "Review the auth module" }] }],
});
```

After both calls, consume the events with `for await (const event of stream)`.